A literal date has no place in the prompt of a recurring Claude Managed Agents job, because every run would receive that same date word for word. Relative phrasing is required instead, for example "the last N days as of this run" or simply "today". The reason lies in how a scheduled deployment starts its runs: it replays its `initial_events` field exactly as written each time.